**Q: I run an IT team. Which agent jobs has monday.com mapped for IT work?**

monday.com mapped three agents for IT under the heading "From ticket to resolution," as listed in an August 2026 claude.com article. The Intake & Triage Agent classifies tickets, auto-resolves common requests, and escalates with full context. The Knowledge Agent detects knowledge gaps and drafts new knowledge-base (KB) articles. The Incident Agent detects incidents, opens war rooms, and triggers post-mortems. IT is one of four common workflows for which monday laid out agent teams, alongside HR, marketing, and the executive office.